An engineer at a logistics firm asks Claude Code to change how invoices are rounded. The result rests on a guess he would not have made, and he wants a way to think about where that guess came from.

The author of "A field guide to Claude Fable 5" (July 6, 2026) offers an analogy of map and territory. The map represents the work to be done: the prompts, skills and context handed to Claude. The territory is where the work has to happen, meaning the codebase, the real world and its actual constraints. The author calls the difference between the two "unknowns." When Claude runs into one, it has to decide using its best guess of what the user wants. The author adds that the more work is being done, the more unknowns Claude might meet, so a larger task leaves more room for such guesses.